# Decision guide: where to take a bug, a question or a change for k12-teacher-skills

The anthropics/k12-teacher-skills repository on GitHub contains the agent skills that come with Claude for Teachers, including `k12-lesson-plan-creation` and `k12-lesson-prep`. Its CONTRIBUTING.md sends different needs to different channels.

| Your situation | Where to go |
|---|---|
| You want to report a bug or other issue | Open an issue on GitHub |
| You have a question | Open a discussion on GitHub |
| You have a change to propose | Open a pull request |
| Your employer may have rights in your contribution | Contact opensource-cla@anthropic.com |

**If you found a bug,** the report should cover five things: steps to reproduce, expected behavior, actual behavior, environment details, and any relevant logs or error messages.

**If you have a question,** the channel is a GitHub discussion.

**If you are proposing a change,** begin with a fork of the repository and a branch created from `main`. After making the change, add or update tests as appropriate, and revise the documentation when public APIs or user-facing behavior are affected. Run the test suite and check that every test passes. The pull request that you then open needs a clear account of what changed and why.

**If you are contributing on behalf of an employer** that may hold rights in the work, the employer should sign the Corporate CLA, where CLA stands for Contributor License Agreement. Writing to opensource-cla@anthropic.com is how that signature is arranged.